**Questions from a new operator of a self-hosted Claude Managed Agents server**

An engineer who inherits a deployment with the Files API turned on (it's in preview on self-hosted servers) often finds settings that look like leftovers. Several of them need to stay.

*We have an old bucket that is no longer the file store. Can I delete it?*
Keep it. The file store is where the server puts file contents, and a file never leaves the store that it first went into. Files from before the change are still in that bucket, and the server can go on reading them while it has access to it.

*Would the same hold for an old directory?*
Only in part. A directory, which is an option for servers on one host, should be kept as well, but its files aren't served after a change of store. Requests for them return a `500` error until the server is switched back to that directory.

*Why does our proxy treat `POST /v1/files` differently from other routes?*
That is the upload route, and proxies must tolerate large, slow uploads on it. The limits to allow are 500 MB for the request body and 50 minutes for the request.

*Buffering is off and the idle timeout is 15 minutes. Should I tighten these?*
Leave buffering disabled for uploads. The idle timeout has to exceed 10 minutes, so 15 minutes qualifies and 5 minutes wouldn't.

*As an administrator, which files can I reach?*
All of them. Access depends on the role, and both administrators and the server API key reach every file. Requests still need the `self-hosted-files-2026-12-09` beta, or the server answers with a `400` error.